Beyond the role ARN in `sub`, an AWS STS identity token carries extra data: `aws_account`, `org_id`, `principal_id`, and any `request_tags` supplied by the caller, all under the `https://sts.amazonaws.com/` claim. A team that wants Claude API federation to depend on, say, `org_id` as well as the role and audience can match on these values in its federation rule. The tool for that is a Common Expression Language (CEL) `condition`.